**Dates on which the Anthropic PHP SDK picked up new Claude models**

Working backward from July 2026, the Anthropic PHP SDK release of 2026-07-24 (version 0.40.0) added `claude-opus-5`. On 2026-06-30, version 0.33.0 added `claude-sonnet-5`. The 2026-06-09 release, 0.28.0, covered two models, `claude-fable-5` and `claude-mythos-5`. Four days earlier, on 2026-06-05, version 0.26.0 had flagged a deprecation, that of Claude Opus 4.1. The release of 2026-05-28 (0.25.0) brought `claude-opus-4-8`, and the one from 2026-04-16 (0.16.0) brought `claude-opus-4-7`.